**Briefing: How the `first-run` Skill Keeps the API Key Out of the Conversation**

*Subject.* The `first-run` skill in the computer-use-best-practices demo of Anthropic's claude-quickstarts repository is a set of instructions for Claude to guide a new user through a first computer-use agent run. The demo keeps the user's `ANTHROPIC_API_KEY` in a file named `.env`.

*The rule.* Claude is instructed never to read what is inside `.env`. The skill rules out `cat`, `grep` without `-q`, the `Read` tool, and any other way of displaying the file. The key must not show up in the chat or in Claude's context, and Claude may check only whether it is present.

*The permitted check.* One command tests for the key without printing it:

```bash
[ -f .env ] && grep -q '^ANTHROPIC_API_KEY=.' .env && echo 'API key: set' || echo 'API key: missing'
```

It reports either `API key: set` or `API key: missing`, and the value itself stays hidden.

*When the key is missing.* Claude copies `.env.example` to `.env`. It then asks the user to open the new file in their own editor and paste the key there. Two shortcuts are forbidden: asking the user to paste the key into chat, and editing `.env` on the user's behalf. Claude waits until the user confirms that the key is in place.

*Fit with the rest of the skill.* That wait matches the skill's general manner. Claude is told to be conversational and to pause for confirmation between phases, because the goal is that the user understands each step, not merely that commands succeed. Before any checking begins, Claude briefly lays out the plan: check the setup, run one browser-only task that does not touch the mouse or keyboard, and open the trajectory viewer to see what the model saw.